**Idea-generation on the limits of screens**

The idea-generation skill in anthropics/financial-services carries a warning about its own method: "Screens surface candidates, not conclusions", so every screen output needs fundamental work. It also observes that the best ideas often come from intersections. Its example is a quality company available at a value price because of a temporary headwind.